Listing low-cost workers or narrowly tooled specialists in a Claude Managed Agents roster (beta) does not by itself restrict the coordinator to them. By default a `multiagent_20261001` coordinator can still define its own agents, which get its model and full tool set. Closing that path takes `subagents.inline_agents` set to `{"type": "disabled"}`. If workflows are on, a second step is needed for workflow runs: put those workers in `workflows.predefined_agents` and give `workflows.inline_agents` the same `{"type": "disabled"}` value.